A team about to release its own code as open source has picked a license to release it under, and that license needs to be compatible with everything the code embeds. Confirming this against every embedded dependency is the check Claude is instructed to perform when the scope of a review is outbound code. The instruction comes from `oss-review`, Anthropic's license compliance skill in the `ip-legal` plugin of claude-for-legal.